A paralegal tells Graham, the help desk technician at her law office, that she tried to open a file in Claude.ai and was turned away. She has no screenshot and can't say which file it was.

Graham can look for the refusal in the Compliance API activity feed. The `claude_file_access_failed` activity records that a user was denied access to a file in Claude.ai. He calls GET `/v1/compliance/activities` with `activity_types[]` set to `claude_file_access_failed` and finds her in the `actor` field. The `claude_file_id` field identifies the file, for example "claude_file_01HX...". The optional `claude_project_id` and `claude_artifact_id` fields show the project or artifact it was accessed through, if any. He should not use the deprecated `filename` field, which is always empty. A page can hold fewer than `limit` activities, so Graham keeps paging until `has_more` is `false`.